# Questions about plugins and skills that members create

These answers are for people who administer plugins for claude.ai and Cowork in a Claude Team or Enterprise organization, using **Organization settings > Plugins & skills**.

**Can we control whether members build their own?**
Yes. The **Policy** tab has switches for what members can do themselves: create and add their own plugins and skills, share them with each other, and publish them to the organization. The **Skill and plugin security scanning** switch is on that tab as well, along with a switch that turns plugins and skills off for everyone.

**Where does a member's request to publish go?**
It appears on the **Requests** tab or page, which lists the plugins and skills that members have asked to publish to the organization. You approve or deny each one there.

**How do I recognize a member-created item in the Inventory table?**
Its **Source** column reads **Member** instead of naming a marketplace or repository, and its **Name** column includes who created it.

**What else does the row tell me?**
**Capabilities** names the connectors and tools the item uses, **Audience** shows who can use it, and **Users (30d)** counts the people in your organization who used it in the last 30 days.

**How do I list only member items, or one person's items?**
Set the **Source** filter to members; it can also show items from your organization's marketplaces or from Anthropic. For one person, choose **Add filter** and then **Author**. On the **Inventory** tab, **Add filter** also offers **Type**, which shows only skills or only plugins. **Search by name** finds a known item, **Audience** filters by who can use it, and **Sort** orders rows by **Newest**, **Name A–Z** or **Most users**.